**One word for what a plugin version touches**

Before offering a plugin to members, a reviewer in a Claude Enterprise organization may want a quick signal of its extent: does it stay within a narrow footprint, act where the member's session runs, or declare an MCP server or a CLI? The Plugins API answers per version with a single value, `contained`, `privileged` or `remote`, and sometimes with `null` when the version is unclassified. That summary is the `reach` field.